**Picking a deployment method by where the MCP tunnel will run**

Where you plan to run a Claude Enterprise MCP tunnel determines which setup path fits. A team with a Kubernetes cluster follows the path built on Helm. A team that wants the tunnel on a Linux host takes the Docker Compose path. Release 3.0.0 serves both, since it was the first to publish Helm chart 3 and the reference Docker Compose file.